**Say a rectangular part barely fits inside round bar stock. I'd guess the claude-for-manufacturing geometry estimate marks that as not fitting, correct?**

Not in the worked example (sample data) of the geometry estimate contract in Anthropic's claude-for-manufacturing plugin. There the marginal fit is recorded as `fits: true` with a warning in `flag`. The stock `fit_check` adds the cleanup allowance to each side of the section and compares the resulting diagonal with the bar diameter:

```yaml
fit_check:
  part_envelope: "2.000 x 1.250 in section"
  cleanup_allowance: "0.050 in per side, plant standard (Plant context)"
  fits: true
  flag: "Section with cleanup is 2.100 x 1.350 in, diagonal 2.496 in, against 2.5 in bar: fits with 0.004 in on the diameter. Any bar at the low end of its size tolerance will not clean up."
```

The diagonal of 2.496 in is under the 2.5 in bar, and the flag warns about undersize bar.